A cloud engineer on an older Claude Code release leaves a session open over lunch, one that has been using the Anthropic API all morning. In a second Claude Code window she runs `/setup-bedrock`. Back in the first window, her next message fails with `Extra inputs are not permitted`, naming the field `diagnostics`. She has no gateway to blame.

Before v2.1.302, Claude Code could show this error with no gateway involved. It appeared when a session that had already used the Anthropic API moved to Amazon Bedrock or Google Cloud's Agent Platform without a restart. Her open session moved to Bedrock when she ran the setup command in the other window.

On versions before v2.1.302, she recovers by running `/clear` in the affected session or by restarting it.